A member connects a folder to a Cowork (local mode) task that asks before edits, and Claude is unable to write to it. On a managed computer running Claude Desktop, this is the expected result of the Claude Code managed setting `allowManagedPermissionRulesOnly`. The fix lies with the administrator, who adds allow rules for the folders members connect. The behavior comes from settings stored on the computer, and it doesn't occur through this key when `requireCoworkFullVmSandbox` is `true` in the Claude Desktop policy.